Rania runs IT for a design agency. Her team uses Claude Desktop on 3P, and she wants the app to call Anthropic directly instead of a Claude deployment hosted by a cloud provider.

She sets the configuration key `inferenceProvider` to `anthropic`. That makes Anthropic's Claude API the inference provider for Claude Desktop on 3P, and she then chooses how users authenticate.

The change moves where requests go. With `inferenceProvider` set to `anthropic`, inference traffic travels to Anthropic's API endpoints and no longer stays inside the agency's cloud provider. The data-residency and compliance statements that Anthropic publishes for Claude Desktop on 3P don't cover this option, so Rania can't rely on them for this setup.